The **Account** tab is one of the tabs in the Account portal, the personal area of the Claude for Government web portal. It shows who the signed-in user is and what access they have. The details listed include the user's name, email address, organization, role, and seat tier. The other tabs, **Usage** and **Sessions**, cover allowance and sign-ins.